**Q: My teammate's Connect storage dialog asks for a provider and mine doesn't. Is one of us broken?**

That depends on the platform. To connect a Google Cloud bucket for Enterprise Frontier Safeguards (EFS, in beta), open the Claude Console's Data retention page (platform.claude.com/data-controls/retention), select **Organization**, and click **Connect storage**, while in the Anthropic organization whose workspaces will use the bucket.

On Claude Platform, you select **Google Cloud Storage**. On Claude Models on Google Cloud (Anthropic managed), no provider is requested and the project number is filled in. Any other behavior there means you're in the wrong organization, so open the Console from that project.

Contact your Anthropic account team if **Connect storage** is missing or unavailable, or if **Google Cloud Storage** shows **Not available yet**.